**The /explain-error command in the Stripe plugin for Claude**

`/explain-error` is a command in the Stripe plugin for Claude. The user types it followed by a Stripe error code or an error message:

```
/explain-error <Stripe error code or message>
```

According to the plugin's marketplace listing, the response has three parts: a plain English explanation of the error, its common causes, and remediation code.